**Q: I use Claude Code on a Max plan. Can I control whether my data goes to training, and which terms apply to me?**

Yes, you can. Max falls under the Consumer Terms, which cover Free, Pro, Max and Ultra users, and consumer users can change their privacy settings, including data training preferences, at any time at https://claude.ai/settings/privacy. Team, Enterprise and API users are covered by the Commercial Terms of Service instead. Beyond control over training preferences, Anthropic's privacy safeguards include limited retention periods for sensitive information and restricted access to user session data. Anthropic's Privacy Center explains retention in more detail, and the Privacy Policy is at https://www.anthropic.com/legal/privacy.